**My test read through the new proxy came back `200`. What's the order for bringing things back up? This is self-hosted Claude Managed Agents on Kubernetes, mid-prep for an upgrade from 0.16.0, with several environments.**

Start with the values files. Put any dispatcher settings into the sandbox values files of both releases, old and new. Apply them using the chart of the release that's currently running, and if a `.spec.replicas` conflict comes up, resolve it.

Once the settings have applied, start the dispatcher (the component that manages sandboxes) in every environment:

```bash
kubectl -n cma scale deployment cma-dispatcher --replicas=1
```

The namespace is the only part of that command you change per environment. Your own workers and your clients come last: start them again after the dispatchers.